Claude Platform's tool runner automates three jobs in a tool use integration: tool execution, result formatting, and conversation management. Without it, your code checks Messages API responses for `stop_reason: "tool_use"`, runs each tool that Claude called, and returns the results itself. Because the tool runner handles that work automatically, it is the recommended choice for most tool use implementations.